**`~/.ssh/known_hosts` and Claude Desktop's built-in SSH client**

The device's `~/.ssh/known_hosts` file is where Claude Desktop's built-in SSH client expects to find a host's key, and the key has to be there as a plain entry. This client never prompts the user to accept a new key, and it doesn't evaluate `@cert-authority` entries. Have users connect to each host once from a terminal before they add that host in the app.